A marketing analyst trying Anthropic's browser-use-demo quickstart asks it to look something up on Google, and the run lands on one of those tests that check whether the visitor is human. This is a known limitation. The demo's README notes that the current Playwright implementation hits CAPTCHAs when searching Google.com. Playwright is what the demo uses to carry out its browser actions. To avoid the problem, the README recommends specifying the website in the prompt, and its illustration is to navigate to Anthropic.com and search for the item there. The analyst can therefore rewrite her request so that it names the site that holds the information. One of the demo's own example prompts already has this form: "Navigate to github.com and search for 'playwright'".